Billing for the Claude API is based on input and output tokens, and the API returns both counts with the response to a request. A Python developer who wants to see the numbers behind the bill for a `client.messages.create` call reads them from `response.usage`. The code below assumes a Claude API `client` and a `prompt` variable, and it calls Claude Haiku 4.5.

```python
response = client.messages.create(
    model="claude-haiku-4-5",
    max_tokens=300,
    messages=[{"role": "user", "content": prompt}],
)
print(response.usage)
```